The skill-creator skill in anthropics/claude-plugins-official gives Claude two filesystem precautions for updating an existing skill. First, since the installed skill path may be read-only, Claude copies the skill to `/tmp/skill-name/`, edits it there and packages from the copy. Second, if packaging manually, Claude stages the files in `/tmp/` first and then copies them to the output directory, because direct writes may fail due to permissions.